**When do thinking summaries show up in a Claude Opus 5.6 stream?**

*I've opted in to summarized thinking on the Claude API and expected it to trickle in while the model works. My TypeScript UI shows nothing for a while and then the summary appears. Bug?*

That timing is expected on Claude Opus 5.6 and Claude Sonnet 5.6. With `display: "summarized"`, these two models deliver a summary only when its thinking block finishes. A thinking block is a content block of type `"thinking"` in the response.

```typescript
const stream = client.messages.stream({
  model: "claude-opus-5-6",
  max_tokens: 64000,
  thinking: { type: "adaptive", display: "summarized" },
  messages: [{ role: "user", content: "Analyze this problem" }],
});
```

Your UI can print a label such as "[Thinking...]" on the `content_block_start` event whose `event.content_block.type` is `"thinking"`, then write `event.delta.thinking` once the summary arrives.